"If anything goes missing, we'll dig it out afterward," says an engineer at a drone-survey company. The agents have map tiles and scripts saved in their sessions, and the deployment runs on Kubernetes.

That plan fails for this rollback. The company is redeploying self-hosted Claude Managed Agents 0.16.x, and sessions can lose their files when 0.16.x or earlier starts. Recovering those files is possible only on Docker Compose, so a Kubernetes deployment has no such fallback.

Copy the needed files beforehand. The moment for it comes once clients are stopped, running sessions have finished where they can, and self-started workers are stopped, but before the old release starts. The advice holds on either platform. On 0.16.x or earlier, sessions that the new release served can also fail or end after the rollback.